Before grading anything, the team behind a hotel-booking email responder wants its operations lead to check the sample guest emails chosen for the eval. The developer's draft lists only the first line of each email. The lead replies "the third one seems off" without knowing what she was meant to judge.

Claude's eval-building workflow has a default shape for this, the inputs review page: a custom HTML page where the user looks over the eval's inputs. It shows every input, each one in full, with its id and tags. It also prints the question that the reviewer is answering, such as "Do these emails represent what guests really send?", and how to answer it: in chat, by case id. The lead can then name a specific id in her reply, and the developer knows exactly which email she means.